The Microsoft 365 connector gives Claude Cowork access to the Microsoft side of a user's messages. Once it is connected, Claude can sweep Teams chats and Outlook threads. In the message sweep workflow, which produces a daily topic-grouped roundup of unread messages, this connector is the one that brings those two Microsoft tools into the roundup.